**The `inference-worker` manifests for EKS federation**

`inference-worker` names both the ServiceAccount and the Pod, in namespace `inference`, in the example EKS manifests for Claude API Workload Identity Federation. The Pod projects an Anthropic-audience token and mounts it read-only (environment variables omitted here):

```yaml
apiVersion: v1
kind: ServiceAccount
metadata:
  name: inference-worker
  namespace: inference
  annotations:
    eks.amazonaws.com/role-arn: arn:aws:iam::123456789012:role/inference-worker
```

```yaml
apiVersion: v1
kind: Pod
metadata:
  name: inference-worker
  namespace: inference
spec:
  serviceAccountName: inference-worker
  volumes:
    - name: anthropic-token
      projected:
        sources:
          - serviceAccountToken:
              audience: https://api.anthropic.com
              expirationSeconds: 600
              path: token
  containers:
    - name: app
      image: your-registry/inference-worker:latest
      volumeMounts:
        - name: anthropic-token
          mountPath: /var/run/secrets/anthropic.com
          readOnly: true
```

`serviceAccountName` links the Pod to the annotated ServiceAccount.